**Q: First time using Claude's server tools. I got `stop_reason: "pause_turn"`. Am I supposed to send a user message saying "keep going"?**

No user message is needed. Server tools such as web search run in a sampling loop on the API side, and the Claude Messages API might return `pause_turn` when that loop hits its iteration limit, which is 10 by default. Add the paused response to your messages unchanged, then send the request again with the same `tools`. In the Python SDK:

```python
messages.append({"role": "assistant", "content": response.content})
response = client.messages.create(
    model="claude-opus-5-6",
    max_tokens=4096,
    messages=messages,
    tools=tools,
)
```

When the paused response includes a `container`, return its ID as well, or earlier files are lost. A request with Resumable Messages (beta) enabled continues with its resumption token instead.